**Where in my Python flow does the goal get attached: at session creation or later? This is for Claude Managed Agents outcomes.**

An outcome, meaning a task plus a grading rubric, is an event, and `sessions.create()` has no field for it. In the two-call approach you create an ordinary session in the Managed Agents beta and then send `user.define_outcome` to it:

```python
session = client.beta.sessions.create(
    agent=AGENT_ID,
    environment_id=ENVIRONMENT_ID,
    title="Financial analysis on Costco",
)

client.beta.sessions.events.send(
    session_id=session.id,
    events=[{
        "type": "user.define_outcome",
        "description": "Build a DCF model for Costco in .xlsx",
        "rubric": {"type": "text", "content": RUBRIC_MD},
    }],
)
```

`RUBRIC_MD` is your Markdown rubric, and work begins when the event arrives. Passing the same event in the session's `initial_events` array merges the two calls into one.